The MCP Registry, located at https://registry.modelcontextprotocol.io/, lets a user browse the Model Context Protocol (MCP) servers that have been published to it. It is a place to explore available servers for someone who wants to extend Claude or another MCP client with additional tools and data. Before connecting Claude to any remote server found this way, the user should still verify that it is authentic and comes from a trusted source.